**Jotform in the Claude marketplace**

Jotform is listed in the Claude marketplace under plugins, and its listing calls it a connector. The tagline reads "Create forms, surveys, quizzes & analyze submissions." Once added to Claude, it lets a user create forms, edit them and analyze the responses they collect. According to the listing, all of this happens directly inside Claude through natural language, so the user does not have to leave the conversation.